**`contentBlockDelta()`, `delta().text()` and `text()`**

These three accessors from the Anthropic Java SDK lead from a raw Claude streaming event to printable text. The first, `contentBlockDelta()`, selects events that carry a content block delta, which is an incremental piece of the response. The second, `delta().text()`, selects deltas that hold text. The third, `textDelta.text()`, yields the value to print. They are chained on the event stream from `createStreaming` with two `flatMap` calls and a `forEach`.

```java
try (StreamResponse<RawMessageStreamEvent> streamResponse = client.messages().createStreaming(params)) {
    streamResponse.stream()
        .flatMap(event -> event.contentBlockDelta().stream())
        .flatMap(deltaEvent -> deltaEvent.delta().text().stream())
        .forEach(textDelta -> System.out.print(textDelta.text()));
}
```